**How to find your monthly Reflect recap in Claude**

Reflect is a Claude feature that summarizes your time with Claude once a month. These steps follow the terms of the beta as announced on July 9, 2026.

1. **Check your plan.** Four plans are named for the beta: Free, Pro, Max, and Ultra.
2. **Open Claude on a listed surface.** The recap is offered on the web and in Claude Desktop.
3. **Confirm that memory is on.** The beta is available with memory turned on.
4. **Go to the recap.** Open Settings, choose Wellbeing, and then choose Reflect. The full path is Settings > Wellbeing > Reflect.
5. **Return the following month.** The recap is monthly, so Reflect gives you one each month.

Two further controls were announced together with the recap: break reminders and quiet hours. Both are optional, so setting them is your choice.

As an example, take someone on the Pro plan who uses Claude Desktop and has memory on. This person meets the plan, surface, and memory conditions and can look for the recap at Settings > Wellbeing > Reflect. A Max subscriber on the web with memory off meets the first two conditions but not the third. Either person can decide separately whether they want a break reminder, quiet hours, both, or neither.